One short line of explanation, written to stderr as the final output and followed by a non-zero exit, is how a clone script tells the user what went wrong on a Claude Code self-hosted runner. When the repository is one the session pushes results to, a non-zero status other than `108` fails the session and surfaces the tail of stderr, so secrets must stay out of it and `set -x` must be gone before deployment. Exiting 0 with no usable checkout fails the session too. These rules apply to the `checkout` lifecycle hook in self-hosted environments, a public beta on Team and Enterprise plans.